**Autofix Bot: a code review plugin from DeepSource Corp**

Autofix Bot is a plugin in the Claude marketplace, where its listing appears at claude.com/marketplace/plugins/autofix-bot. The company behind it is DeepSource Corp. Its listing describes it as a code review agent, meaning software that examines code and reports the problems it finds.

The plugin detects three kinds of problems. The first is security vulnerabilities, which are weaknesses in code that an attacker could exploit. The second is code quality issues, a broader group of flaws in how code is written that are not necessarily security risks. The third is hardcoded secrets, meaning credentials such as passwords or keys that a developer has written directly into the code.

On the question of method, the marketplace listing states that Autofix Bot combines 5,000+ static analyzers. A static analyzer inspects code without running it. According to the listing, these analyzers scan two targets, the user's own code and its dependencies, which are the outside packages that a project relies on. What they scan for is CVEs, short for Common Vulnerabilities and Exposures, the publicly catalogued security flaws that each carry an identifier. The figure of 5,000+ analyzers is the listing's own claim about DeepSource Corp's plugin.